**Q: My notes say Claude Code sends just one auth header when it fetches the model list from our gateway. Today's logs show two. Did something change?**

Your notes describe older releases. From v2.1.248 onward, Claude Code's gateway model discovery request (the startup `GET /v1/models` call that populates the `/model` picker) includes both `Authorization` and `x-api-key`. If the value for one of them doesn't resolve, Claude Code leaves that header off, so you may still see a single header on some requests. Versions before v2.1.248 chose exactly one: `Authorization` alone when `ANTHROPIC_AUTH_TOKEN` was set, and `x-api-key` alone in every other case. If your developers run a mix of versions, expect both patterns in your gateway logs.